An individual account, a Pro or Max plan, and the Claude Desktop app on macOS: these describe who could get the computer use beta that Anthropic announced on September 2, 2026. People who meet those conditions can have Claude click, type, and open apps in the background on their Mac. The beta feature is Background mode for computer use.